Turning a Claude Code plugin on for everyone in a repository is done in `.claude/settings.json`, though that installs nothing and every user has to install the plugin. Personal preferences belong in `~/.claude/settings.json`. An override for one machine goes in `.claude/settings.local.json`, which is gitignored when Claude Code saves a setting to it. All three files use the same key for this, `enabledPlugins`.